**Q: I have auto-fix off for my cloud sessions, yet a thread in my Claude project pushed a commit after CI failed on its PR. Bug?**

That's expected. In Claude Projects (public beta on Pro, Max, Ultra, Team, and Enterprise plans), a cloud thread, meaning a project task running as a cloud session, keeps watching a pull request after it opens, with auto-fix turned on. This holds whether or not auto-fix is on for your other cloud sessions.

While watching, the thread pushes fixes when CI fails, addresses review comments, and replies in the thread when checks pass and the pull request is ready for you. It does this unless you tell it otherwise.